**Missing versus null in Claude API payloads: can the Java SDK tell them apart?**

*In my own DTOs, both cases end up as `null`. Curious whether the Anthropic Java SDK has the same blind spot.*

It can represent both cases. The Anthropic Java SDK holds its fields as `JsonField<T>`, a wrapper around the value's type, in place of a plain `T`. Telling an absent value from an explicitly null one is one of three things that this design enables. The second is lazy validation, meaning that the API response is checked against the expected shape lazily rather than up front. The third is support for undocumented API functionality, which lets you use parts of the Claude API beyond what the SDK's types describe.